The builder of a sheet-music arrangement agent runs a Sonnet model and figures a conditional hint is low risk: "if there's a non-obvious decision, get advice now." Surely the model will brush it off unless the piece is hard.

In testing it mostly didn't. This agent uses the advisor tool (beta, Messages API, header `advisor-tool-2026-03-01`), which lets the executor model consult a higher-intelligence advisor model, and the hint is the mid-conversation nudge. When Anthropic sent the nudge at turn 2, 74 percent of nudged attempts on Sonnet executors called the advisor immediately (98 percent on Claude Haiku 4.5), while Sonnet pass rates didn't measurably change.

A reminder at turn 2 therefore tends to pull the consult forward, possibly before the executor has gathered context. Before adding it, record the turn at which a `server_tool_use` block named `advisor` first appears. If calls reliably start at turn N, place the nudge after N.